**Worked example: passing news between two Claude Code projects**

Priya keeps several Claude Code projects, each an ongoing conversation where Claude coordinates related tasks (Projects are in public beta). She is on a Max plan. Claude in one of her projects can message Claude in another to pass on a decision, ask a question, or hand over work. Pro, Max, and Ultra plans include these messages. Had she been on Team or Enterprise, an Owner would first need to turn on **Messages between projects** at **Organization settings > Projects** (claude.ai/admin-settings/projects).

**Step 1: write the request.** In the conversation of the project where the work happened, she says what to send and names the destination:

> Tell my Payments API project that the v2 endpoint is live

**Step 2: approve the first message.** Because she hasn't messaged that project before, Claude shows her the message and asks before sending. She has three choices:

* **Allow once** sends only this message.
* **Always allow** sends it and lets these two projects message each other from then on.
* **Deny** leaves it unsent.

She expects regular traffic between the two projects, so she picks **Always allow**.

**Step 3: ask a different project a question.** Next she writes:

> Ask my Docs site project which pages still mention the old endpoint

This is her first message to the Docs site project, so Claude displays it and asks again. She clicks **Allow once**.

**Step 4: read the answer.** If Claude in the Docs site project replies, the reply shows up in the conversation Priya sent the question from, so she reads it without switching projects.